**Incident review: three speed-ups stacked on a threaded Claude API conversation**

*Background.* A travel-planning assistant calls the Claude API through an SDK helper. In one sprint the team added a model router that picks a model per turn, a hedged request (the same call sent twice, with the faster reply kept), and code that rewrites `system` when the traveler changes destination. Later turns became slower, and no exception was logged.

*First finding.* Nobody had written `thread` anywhere in the repository, so message threads had been ruled out as a factor. A message thread lets calls after a conversation's first send only their new messages, and some SDK helpers and tool runners add the `thread` field on their own. A capture of an outgoing request showed the field.

*Second finding.* All three additions conflict with a thread. A thread holds part of the request fixed, which clashes with anything that changes a setting partway through a conversation: a router, an edit to `system` or `tools`, or a top-level change of effort or thinking. It also clashes with sending one call twice, which covers hedged requests and client retries.

*Third finding.* The clean error log proved nothing. When a continue (a call that carries on an existing thread) cannot go on, the entire conversation is sent again, and that is slower than having no thread. An SDK helper may resend, or drop the thread, without surfacing any error to the application.

*Actions.*

1. Check each latency technique in use against the thread's field rules and its list of unsupported features.
2. Log request bytes for every call.
3. Count the large requests that follow each conversation's first call, and publish that count next to every timing on the dashboard.